**Q: We onboard a lot of people at once, and partway through the run Zoom starts answering with 429s. What's the recommended way to deal with that?**

A 429 Rate Limit error from the Zoom REST API means that too many requests were sent, according to the "User and Meeting Creation Chain" guide in the partner-built Zoom plugin (anthropics/knowledge-work-plugins on GitHub). The guide advises two measures. One is exponential backoff, which means waiting progressively longer between retries. The other is batching operations. The guide's sample meeting-creation helper only detects the condition and throws, so the backoff is something you add:

```javascript
if (error.response?.status === 429) {
  throw new Error('Rate limit exceeded. Try again later.');
}
```